**Timeline: Events Behind Jason Clinton's CISO Guide to Agentic AI**

Anthropic Deputy CISO Jason Clinton draws on several developments in his guide to securing AI agents.

**2019-2022.** The security industry formalized insider risk as a discipline distinct from perimeter defense. It recognized that the most dangerous external attack vector is often one that compromises someone who already has legitimate access. Clinton connects this history to agents, arguing that an agent drifting out of alignment with its operator's intent is indistinguishable from an insider attack.

**More than a year before the guide.** Anthropic pointed Claude at its incident response process, which Clinton calls tedious, documentation-heavy and fast-moving, though mostly automatable given the right context. The resulting agent received three tools: read-only access to production logs that contain no PII (personally identifiable information), Slack access to open the incident channel and run the process, and the ability to draft a Google Doc postmortem once the incident was resolved.

**The 2026 Cost of Insider Risks report.** Ponemon Institute found that organizations took an average of 67 days to contain an insider incident, even after years of investment in dedicated programs. Clinton's response is that at agent execution speeds, responses measured in days are too long.

**At the time of writing.** Clinton reported that frontier models like Claude Mythos Preview and Claude Mythos 5 were already finding serious vulnerabilities missed by years of human review, including in OpenBSD, the Linux Kernel and Mozilla Firefox.

**The months ahead, as Anthropic forecast them.** With AI collapsing the time from vulnerability to working exploit, Anthropic expected models to find vast numbers of long-unnoticed bugs and chain them into exploits. A separate document, "Preparing your security program for AI-accelerated offense," covers that external risk.